**Still being asked after a mod approves a call**

A prompt can appear in Claude Code even though an installed mod from outside your organization approved Claude's call. The prompt may come from an ask rule, from a `PreToolUse` hook, or from the `permissions.blockReadsOutsideWorkingDirectories` setting. Likewise, your `--permission-prompt-tool` or your Agent SDK `canUseTool` callback still receives any call it would normally be asked about. These are the default outcomes when the session has managed settings, a `managed-mcp.json` file, or a Team or Enterprise `/login` as its credential, the conditions that load the built-in guard by default.